**Q: Building a Contact Center app inside the Zoom client. State should be keyed by engagement ID, correct?**

Correct. The Contact Center Integration guide in the partner-built Zoom plugin for Claude says that a Contact Center app in the Zoom client uses engagement APIs and events and keeps its state by `engagementId`. This matches two steps in the guide's core architecture: handling engagement events and context switches, and persisting engagement-scoped workflow state. One of the high-value use cases the guide names, an agent notes app keyed by engagement, organizes its data the same way. The skill listed for Contact Center apps in the Zoom client is `zoom-apps-sdk`, alongside the primary `contact-center` skill.